**Briefing: Anthropic's guide to AI adoption in life sciences**

"The Enterprise AI Transformation Guide for Life Sciences" is a guide from Anthropic, published among the guides in the resources area of claude.com at https://claude.com/resources/guides/the-enterprise-ai-transformation-guide-for-life-sciences. Its listed reading time is 35 minutes.

*The situation it describes.* The guide opens with a statement about the industry. According to Anthropic, life sciences organizations are giving frontier AI to two groups of people in particular: their scientists and their regulatory teams. The organizations that moved first, which the guide calls "early movers," are reported to be seeing real gains, and the gain that the guide names is speed, meaning how quickly they can work. Both statements are written in the present tense, as things that are under way.

*What Anthropic says it offers.* The second opening statement concerns Anthropic's own work. The company says that it has developed an approach to bringing AI to life sciences organizations, and it describes that approach as proven. Two qualifiers come with the claim. The approach was developed while working alongside Anthropic's customers, and it is, in the guide's words, "built for the realities of regulated science."

*Whose claims these are.* Both the report of faster work among early movers and the description of the approach as proven are Anthropic's own statements, made in the introduction to its guide.